**I read that MCP tunnel certificates last five years. So there's nothing to renew for a long while?**

Five years is the validity of the CA that the setup component generates. The server certificate, which the tunnel proxy presents, is much shorter-lived. Whether it comes from `setup init` or from `setup renew-cert`, it's valid for `2160h`, or 90 days, by default. Both commands accept `--cert-duration` to choose another period. For example, this issues a 30-day certificate under Docker Compose:

```bash
docker compose run --rm setup renew-cert --output=dir:/path --cert-duration=720h
```

Without that flag, expect the server certificate to expire 90 days after it's issued. MCP tunnels on Claude Platform are in research preview.